Soo-jin, a researcher, has a Remote Control session of Claude Code running on her lab workstation. From a session on her laptop she wants to ask it for a status update, but until now the laptop session could only answer after the workstation had written first.

Claude Code 2.1.225 lifted that restriction. `SendMessage`, the tool that sessions use to message each other, can now start a conversation by name with the user's Remote Control sessions on other machines. `ListAgents`, which discovers sessions, shows them in this form:

```
name [ref]
```

The release added a safeguard too. A Remote Control recipient that the user already confirmed is never swapped for a same-named session on the local machine when its own list couldn't be checked. A laptop session sharing the workstation session's name will not replace Soo-jin's confirmed recipient in that situation.